**How SDK events reach the Unity scene in the Zoom Plugin's design**

An update to the Unity scene and UI that begins as an SDK event arrives by way of the Session Manager Script, which receives the event callback first and then changes the scene. Tracing the path further back, the callback comes from the same component that the Session Manager calls to use the SDK. In the Video SDK Unity architecture of the Zoom Plugin, a Claude plugin for Zoom integrations, that component is the Zoom Video SDK Unity Wrapper.